**Q: A teammate told me to type `/tui classic` to get out of fullscreen in Claude Code, but I've always used `/tui default`. Did my command get removed?**

It wasn't removed. Claude Code 2.1.327 (November 17, 2026) added `/tui classic` as the name for the non-fullscreen renderer, and `/tui default` still worked in that release. You and your teammate were naming the same renderer:

```
/tui classic
/tui default
```

The `classic` name arrived in 2.1.327, so a person on an older install wouldn't have it yet. For that renderer, `classic` is the newer name and `default` is the earlier one that was kept.